The `/build-zoom-bot` skill in the partner-built Zoom plugin for Claude has a four-step workflow, and its last step reads: "Call out environment and lifecycle constraints early." The three steps before it clarify what the bot needs to do, route the project to Zoom's Meeting SDK and RTMS, and add the REST API and Webhooks when needed. Although the instruction is listed fourth, it asks Claude to raise these constraints early.